A birdwatching app is modernizing the lead agent that verifies sighting reports, which pile up by the hundreds during migration season. The developer has drafted the new team settings but left the agent's instructions untouched.

When a Claude Managed Agents (beta) agent moves from `coordinator` to `multiagent_20261001`, it normally gets `workflows: {"type": "enabled"}`. The exceptions are when workflows are unwanted or cost must stay low. Dynamic workflows let the agent run many agents in phases in the background, and it starts a run when its `system` prompt says the task calls for one. That line therefore travels in the same `agents.update()` call:

```python
system="You verify bird sightings. For a large backlog, start a workflow run.",
multiagent={
    "type": "multiagent_20261001",
    "subagents": {"type": "enabled", "predefined_agents": [checker.id],
                  "inline_agents": {"type": "disabled"}},
    "workflows": {"type": "enabled", "predefined_agents": [checker.id],
                  "inline_agents": {"type": "disabled"}},
},
```

Sessions then need a budget. Amazon Bedrock accepts only `coordinator`.